# Glossary: platform and data terms for scheduled deployments

**Scheduled deployment.** A Claude Managed Agents resource that lets an agent start sessions by itself on a cron schedule. It is created and managed with the Deployments API, part of the Claude API.

**Beta status.** Scheduled deployments are in beta on every model. They are offered through the Managed Agents API on three platforms: the Claude API, Claude Platform on AWS, and Claude Models on Google Cloud (Anthropic managed).

**`managed-agents-2026-04-01`.** The beta header that scheduled deployments require. Beta headers give access to experimental features and new model capabilities before these become part of the standard API.

**Session.** The unit of agent work that a deployment starts. A session is a stateful resource.

**Transcript.** The record belonging to a session. It persists until the developer deletes it.

**Zero data retention (ZDR).** Managed Agents is not eligible for ZDR, and this includes scheduled deployments.

**Legacy ZDR.** The one exception to the entry above: self-hosted Managed Agents under Legacy ZDR.

**HIPAA eligibility.** Managed Agents is not eligible for HIPAA. Because the status applies to every Managed Agents sub-feature, scheduled deployments aren't eligible either.

**Applicable endpoints.** The endpoints named for Managed Agents data handling are `/v1/agents`, `/v1/sessions` and `/v1/environments`.

**Creator access (Google Cloud).** On Claude Models on Google Cloud (Anthropic managed), revoking the Google Cloud access of the person who created a deployment has no stopping effect, and the deployment keeps running. Pausing or archiving it is how to stop it, for example with `client.beta.deployments.pause(deployment.id)` or `client.beta.deployments.archive(deployment.id)` in the Python SDK.